An analyst in a retailer's security operations team already pulls Claude activity into her monitoring system. She wants a warning whenever someone uploads a file with the company's strictest classification, and she hopes to avoid building another integration.

In Claude Enterprise, the IDs of Microsoft Purview sensitivity labels appear in a new field on upload events in the Activity Feed of the Compliance API. Because the field sits on events in that feed, her SIEM (the team's security monitoring system) can read the IDs from the same feed, with no new endpoint. Anthropic's example matches her goal: set an alert for the ID of your Highly Confidential label.

The alert has boundaries. IDs can be included for Word, Excel, PowerPoint, and PDF files, not every label or upload is covered, and the feature was in beta as of December 9, 2026.